**Memory store `archived_at`**

`archived_at` is a field of the Claude API's `BetaManagedAgentsMemoryStore` object, the beta representation of a memory store (a named container for agent memories). Its value is either a string or `null`. For an archived store, it gives the time of archiving in RFC 3339 format. For a store that has not been archived, it is `null`. Archiving is permanent: once done, it can't be undone.